**Base44 and the two gaps in no-code app building**

Base44 is a platform for people who want to create apps but don't write code. A user describes an application in natural language, and Base44 turns that description into a fully functional app with a backend, a database, user logins and analytics. The company is now part of Wix, and Anthropic profiles it in a Claude Platform customer case study.

That case study frames Base44's challenge as two gaps. The first lay between ideas and architecture: most app-building tools required users to think like developers, while people tend to describe what they want to accomplish rather than how to architect it. The second was design. Under traditional approaches the backend might work, but interfaces looked raw and unfinished, so teams still needed developers or designers before a prototype was ready for production. Base44 needed an AI that could close both gaps.

Base44 built a multi-model platform, meaning that users choose which AI model generates their app. The team made Claude Sonnet the default "creative center," citing its ability to understand intent from broad prompts, generate clean code with proper structure, and produce polished interfaces.

According to the case study, Claude lets Base44 users do five kinds of work. They can convert descriptions into working apps with proper data models and user flows. They can get polished interfaces that feel ready to use without redesign. They can refine and debug apps through natural conversation, and generate modular code that properly uses hooks, context and providers. They can also hand Claude meta-tasks, which is work about the app rather than the app itself, such as writing product requirements and breaking down complex features.